**Update a Memory on Google Cloud (Anthropic managed)**

On Google Cloud (Anthropic managed), the beta Update a Memory endpoint is reached at `claude.googleapis.com`, with the project and workspace ID embedded in the URL before `/invoke/v1/memory_stores/...`. Authentication uses a bearer token printed by `gcloud auth application-default print-access-token`. The documented example sends the version and beta headers shown here.

```bash
curl https://claude.googleapis.com/v1/projects/$ANTHROPIC_GOOGLE_CLOUD_PROJECT/locations/global/workspaces/$ANTHROPIC_GOOGLE_CLOUD_WORKSPACE_ID/invoke/v1/memory_stores/$MEMORY_STORE_ID/memories/$MEMORY_ID \
    -H 'Content-Type: application/json' \
    -H 'anthropic-version: 2026-10-21' \
    -H 'anthropic-beta: agent-memory-2026-07-22' \
    -H "Authorization: Bearer $(gcloud auth application-default print-access-token)" \
    -d '{}'
```